**Worked example: from a rough idea to a build in Claude Code**

A developer wants rate limiting on a public API but has not decided how it should behave. Instead of settling every detail alone, she opens Claude Code and asks to be interviewed:

```text
I want to add rate limiting to the public API but haven't thought it through yet. Interview me until you could write the spec, then write it to SPEC.md.
```

Claude replies with multiple-choice questions about the open points. It asks whether limits apply per user or per key, what happens to requests over the limit, and what is out of scope. The questions keep coming until her answers add up to a specification, which Claude writes to `SPEC.md`.

She does not continue in that conversation. She starts a fresh session for the build, so the work begins with a clean context and a written definition of done. Rather than summarizing the spec from memory, she types `@` and the path, which includes the file's contents in her message:

```text
build the rate limiting described in @SPEC.md
```

Later a run fails and leaves a log behind. She again hands over the material rather than paraphrasing it, this time by piping it from her shell:

```bash
cat error.log | claude -p "what's going on here"
```

Had the error appeared on screen instead, she could have pasted a screenshot of it into the prompt. She keeps `SPEC.md` after the build, because it is also the file she will point the reviewer at.